**Where gotchas belong in an Agent Skill**

Gotchas, the environment-specific facts that defy reasonable assumptions, should stay in `SKILL.md`, the file whose full body loads when a skill activates. Placed there, they are read by the agent before it encounters the situation they describe. A separate reference file works if the skill tells the agent when to load it. The risk is with non-obvious issues, where the agent may not recognize the trigger for loading that file.